**Can ACH cover our usage credits on self-serve Claude Enterprise, or only the subscription?**

Both. An organization paying by ACH bank transfer on a self-serve Claude Enterprise plan can use it for subscription invoices and for credit purchases, the credits being how self-serve plans pay upfront for usage. The catch is timing: credits bought with ACH aren't added to your account until the payment settles, so they won't show up the moment you send the transfer. Buy ahead of when your team needs them. Auto-reload isn't available with ACH payments either, though you can add a credit card to the account to set it up.